**The example I copied for archiving a session starts with `https://api.anthropic.com`. Is it fine to paste as is when our Claude Managed Agents server is self-hosted?**

Change the address first. Requests for a self-hosted server go to `$ANTHROPIC_BASE_URL`. If you leave `https://api.anthropic.com` in place, the request carries your single sign-on token or your server's API key to Anthropic.

The same holds for any documentation example that you follow against your server, such as updating a session's tools, listing events, or sending an interrupt. Work in a terminal that points at your server, and begin each URL with the variable, as in `$ANTHROPIC_BASE_URL/v1/agents/{agent_id}/unpause`.